**Decision guide: can you use Claude for PowerPoint, and what does it draw on?**

Claude for PowerPoint is Anthropic's product for building slides with Claude in PowerPoint. According to Anthropic's changelog, it now builds several slides at the same time, which shortens the wait for a complete deck. Four questions settle whether it is open to you and how your use of it is limited.

1. **Which Claude plan are you on?** General availability covers the Pro, Max, Team, and Enterprise plans. If your plan is one of those four, move to the next question.

2. **Where do you run PowerPoint?** Anthropic lists three platforms: the web, Windows, and Mac. Any of the three qualifies.

3. **Is your PowerPoint version supported?** The right plan and platform are not the whole requirement. Anthropic limits availability to supported versions of PowerPoint, so the version matters as well.

4. **Which account does it use?** Claude for PowerPoint works with the Claude account you already have. The usage limits that apply are that account's limits.

Someone on a Max plan who works in a supported version of PowerPoint on a Mac passes the first three checks. That person uses Claude for PowerPoint through their existing Claude account, under its usage limits, and can have a deck built with several slides in progress at once.